List Effective Spend Limits is a Claude API endpoint for organizations, listed in the beta reference. For each member of the organization, it gives the effective spend limit along with the member's period-to-date spend. It is a GET request to the `effective` path under spend limits.

```
GET /v1/organizations/spend_limits/effective
```